**My Claude Code plugin command goes quiet while it talks to an MCP server. How should it keep the user informed?**

Tell the user what is happening before the call and show progress after it. The tool-usage guide in the mcp-integration skill of Anthropic's plugin-dev toolkit gives this Asana example for an MCP (Model Context Protocol) search:

```markdown
Steps:
1. Inform user: "Searching Asana tasks..."
2. Call mcp__plugin_asana_asana__asana_search_tasks
3. Show progress: "Found 15 tasks, analyzing..."
4. Present results
```

For long operations the guide advises warning the user up front, with a line such as "This may take a minute...". The command then breaks the work into smaller steps with updates, shows incremental progress, and gives a final summary when the work is complete.